One generic MCP tool can run any action in a large catalog if it checks its input before dispatching. In the search + execute pattern from Anthropic's mcp-server-dev plugin, the inputs are `action_id: z.string()` and `params: z.record(z.unknown())`. An ID missing from the catalog produces an "Unknown action" error. For a known ID, `validate(params, action.paramSchema)` runs first, then `dispatch(action, params)`, and the outcome is returned as JSON text. The `build-mcp-server` skill names this tool `execute_action`.